To save money, the team behind a garden-design assistant plans to hand old messages to a different model with a bare system prompt and no tools, and ask it for a digest. On-demand compaction (Claude API beta `compact-2026-09-04`) produces the summary for them, but the request has a fixed recipe that rules this plan out.

The compaction request takes the `messages` of a request that the app already sent, unchanged. It goes to the model that the conversation runs on, with the conversation's own `system`, `tools` and `thinking` settings. Two things are set for the occasion: the `compaction` field, and a `max_tokens` with enough room for a summary.

```json
"compaction": {"type": "summarize"},
"max_tokens": 16000
```

In practice, the assistant stores each outgoing request and reuses one as the base. The beta header goes on this request too.